**Q: What does Fingerprint actually collect, and where on a site?**

Fingerprint captures what it calls device intelligence signals. Its listing for the Fingerprint connector in the Claude marketplace gives four examples: bot detection, VPN usage, browser tampering and visitor behavior. The listing introduces these with "including," so it presents them as examples of the signals. As for where, Fingerprint gathers them on a site's highest-risk pages and actions, and the listing names login, checkout and account creation as typical cases. The Fingerprint MCP Server is the connector that lets Claude query this signal data in conversation on the user's behalf.